**Three fresh keys, the same rejection**

A developer testing a knitting-pattern explainer in his local browser has created three API keys in a row. Each request from the page comes back with a 401 error, although his Anthropic TypeScript SDK client enables browser support:

```typescript
const client = new Anthropic({ dangerouslyAllowBrowser: true });
```

Before making a fourth key, he should look at how his organization and workspace are configured. Some settings there block Claude API requests that come from a browser, and zero data retention (ZDR) is one of them. The block shows up as a 401 error. The `dangerouslyAllowBrowser` option turns on browser support in the SDK, where it is off by default, but those settings still apply when the option is `true`.

ZDR is an example and not the only such setting. The recommended design is to call the Claude API from his own back end instead of from browser code.